**Our team reaches Claude through direct Messages API calls, Claude Code and Managed Agents. Which of those accept a task budget?**

Only the direct Messages API calls do. A task budget is an advisory token allowance for a whole agentic loop, and it is a beta feature of the Messages API. It requires a supported model, such as Claude Opus 5.6 or Claude Sonnet 5.6, and the `task-budgets-2026-03-13` beta header.

Claude Code, Cowork and Claude Managed Agents don't offer task budgets. To cap spend in Claude Managed Agents, use session budgets instead. A Managed Agents budget's amount is given in cents, so "500" means $5.